After finishing her setup conversation, an in-house IP counsel wants to open the file holding her answers and see whether it sounds like her. She used the cold-start-interview skill from the ip-legal plugin in Anthropic's anthropics/claude-for-legal repository. That skill tells Claude to write the practice profile, the record of how her practice does IP work, to this config path:

```
~/.claude/plugins/config/claude-for-legal/ip-legal/CLAUDE.md
```

Claude is told to create the parent directories if they are missing. The profile's sections follow a template kept in the plugin itself, which serves as the scaffold:

```
${CLAUDE_PLUGIN_ROOT}/CLAUDE.md
```

The template supplies the structure, while the completed profile goes to the config path. For the content, the skill's instruction is to "Use the lawyer's own words where possible," so she can expect to find her own phrasing in the file.